A senior adviser wants to arrive at a client's yearly meeting with ideas to discuss, beyond a report of what already happened, and she worries about overlooking an area.

The Proactive Recommendations step of the `client-review` skill covers this. In the `meeting-prep-agent` plugin of Anthropic's `anthropics/financial-services` GitHub repository, the skill has Claude suggest, based on the review:

- rebalancing trades, if drift from target allocation exceeds thresholds
- tax-loss harvesting opportunities
- cash deployment or withdrawal planning
- Roth conversion opportunities, if applicable
- beneficiary updates or estate planning needs
- an insurance review covering life, disability and LTC (long-term care)

Two items are conditional: rebalancing depends on drift passing the thresholds, and Roth conversions appear only where applicable. The repository's README states that its agents do not make investment recommendations or execute transactions. They draft work for a qualified professional, so she reviews each suggestion herself.